Claude Managed Agents, Anthropic's APIs for cloud-hosted agents, took over scalability and reliability for Rakuten's agents, according to Yusuke Kaji, Rakuten's General Manager of AI for Business. With that handled, he said, managing the agent execution layer was no longer Rakuten's core objective. Kaji said the same engineering talent could be redirected toward what differentiates the company: the agentic experience itself, and the safe, governed integration of agents with corporate systems.